A pending email invitation to a Claude artifact depends on the person who sent it. If that sender leaves your organization or loses edit access to the artifact, their pending invitations stop working. Accepted invitations are unaffected: those people keep access until someone removes them. Inviting people to artifacts by email is in beta on Pro, Max, Ultra, Team, and Enterprise plans.